**Q: I've run Claude Code for a while and always figured `DISABLE_TELEMETRY` does exactly one thing: stop outbound telemetry. Any side effects before I put it in our managed settings?**

It does more than its name suggests. When you set `DISABLE_TELEMETRY` in managed settings, the settings your organization deploys to developers, Claude Code also stops fetching feature flags for every developer that policy reaches. A second consequence is that the usage data behind your organization's analytics dashboard is no longer sent for those same developers. So the one `env` entry, `"DISABLE_TELEMETRY": "1"`, turns off operational telemetry, dashboard usage data and feature-flag fetching together. If your team uses Remote Control, review its requirements before you deploy the variable.